**Building your own evaluation system**

Anyone building their own system for evaluating Claude prompts should expect complexity in implementing effective graders, the components that assign quality scores to Claude's responses. That difficulty still leaves a solid base to build on: draft the prompt, assemble sample inputs, run them through Claude, grade the answers, then revise and repeat. This base is the five-step prompt evaluation workflow from Claude Academy's course "Claude with Google Cloud's Vertex AI".